To call the Claude API from a Ruby project, first confirm that the project runs on Ruby 3.2.0 or a later version, since that is the minimum Anthropic's Ruby library requires. Then run `bundle add anthropic` so that Bundler records the dependency in your `Gemfile`. The gem that this command adds, `anthropic`, is the Anthropic Ruby SDK.